A quality assurance engineer has changed a few lines in a client library and wants to run its automated checks before proposing the change. He has heard that most of them need something running in the background to answer their requests, and he wants to know what to start.

In anthropics/anthropic-sdk-typescript, the repository of the Anthropic SDK for TypeScript, most tests require a mock server, a stand-in for the real API, set up against the OpenAPI spec. The repository's CONTRIBUTING.md links to steady (github.com/dgellow/steady) for this server. He starts it with the repository's script:

```sh
$ ./scripts/mock
```

Then he runs the tests:

```sh
$ pnpm run test
```

The requirement covers most tests rather than every one, so for a full run he starts `./scripts/mock` before `pnpm run test`.